Following a habit from other tools, the admin of a library catalog assistant plans to unplug the old Amazon S3 bucket from a Claude Platform workspace, save, and then plug in the replacement.

For customer-owned storage with Enterprise Frontier Safeguards (EFS, in beta), that order causes a problem. With the old bucket taken off first, new Sealed Safety Data, the data that Anthropic writes to the bucket under `slab/` or `safeguards-data/slab/`, can go to Anthropic-managed storage.

The correct approach is a direct swap in the Claude Console, done after the new bucket is created and connected:

1. In the workspace, choose the new bucket under **Sealed Safety Data storage**.
2. If **Safety Case and Transcript storage** also names the old bucket, choose the new bucket there as well.
3. Save.

The swap doesn't take effect right away, so the old bucket and Anthropic's access to it stay in place.